**Where does the cache marker belong in a warm-up request to Claude? Last block, like usual?**

Not the last block of the request. In a pre-warm call (`max_tokens: 0`, sent to fill the prompt cache early), the last block is the throwaway user message. A `cache_control` breakpoint there keys the entry to that placeholder, and the follow-up request won't hit it.

Put an explicit breakpoint on the last block that the pre-warm and the follow-up request share, typically the system prompt or tool definitions. For the same reason, automatic caching, the single top-level `cache_control` field on the Claude API, is unsuitable here: it places the breakpoint on the last block, which is the placeholder.